**The no-data limit on streams (Anthropic Python SDK)**

The no-data limit in the Anthropic Python SDK makes a stream that has already started fail once 5 minutes pass without any data, by default. To change it, pass `timeout` to `with_options()` for the streaming request; `None` removes the limit. Setting `timeout` on the client has a wider effect, since it also alters the limit for non-streaming requests.

```python
from anthropic import Anthropic

client = Anthropic()

stream = client.with_options(timeout=None).messages.create(
    max_tokens=1024,
    messages=[{"role": "user", "content": "Hello, Claude"}],
    model="claude-opus-5-6",
    stream=True,
)
```